The dbt plugin for Claude lets users browse the models in a dbt project, and eight of its tools are model-related. The plugin's page in the Claude marketplace, claude.com/marketplace/plugins/dbt, names them:

```
get_all_models
get_mart_models
get_model_details
get_model_parents
get_model_children
get_related_models
get_model_health
get_model_performance
```

Every name in this group begins with `get_` and contains the word "model" or "models."